**Q: Claude just left comments on my GitHub pull request and I never installed anything. What is this?**

That is Code Review, a managed service that your Claude organization turns on for a set of GitHub repositories. After it's switched on, Claude reviews the pull requests in those repositories, which explains why comments appeared on yours.

Claude reports what it finds in three places:

- inline comments on the pull request
- a summary in the body of the review
- a check run named **Claude Code Review**

If you see a check with that name on your pull request, the repository is one of those your organization chose for Code Review.